**Removed content that can still appear in an export**

Content that a user has already removed from a design or slide deck can still leave the device in a Claude Desktop on third-party (3P) export. The zip file stores as many as five saves of every design or deck together with its uploads, and it copies the database that belongs to the design or deck, where a script can keep data. Comments aren't exported. Turning off `artifactsEnabled`, `artifactsDesignEnabled`, or `artifactsSlidesEnabled` doesn't stop designs and decks from being written to the export.